**For our runbook I need the exact list: which failures does the Claude PHP client repeat with zero config, and how often?**

With default settings, the Anthropic PHP SDK retries these failures:

- connection errors
- timeouts
- 408 Request Timeout
- 409 Conflict
- 429 Too Many Requests
- 5xx server errors

Each gets up to two retries, so one call makes three attempts at most. An `x-should-retry` response header (`true` or `false`) takes precedence over the status when it is present, which is worth a line in the runbook. To raise, lower or disable the count, use the `maxRetries` request option, either on the client or on a single request.